In a code review bot, each pull request is one long conversation with Claude. Most files are trivial, yet partway through comes a concurrency change that deserves more care. The developer wants to raise quality at that point in the thread.

Per-message effort on the Claude API addresses this. Effort is the setting whose levels trade cost against quality, and the per-message form is requested with two pieces: a system message and a beta header. It follows rules that the developer must check first: where in the conversation the message has to go, when the change takes effect, and how long it holds. The feature also has its own errors and restrictions, and a defined set of platforms and models that support it.

The request shape and all of those rules are at:

```
https://platform.claude.com/docs/en/build-with-claude/effort-per-message.md
```